**Q: What does the cash-flow-snapshot skill show in chat when it finishes, and can I base a loan decision on it?**

In the worked example of the cash-flow-snapshot skill in Anthropic's Small Business plugin, Step 6 gives a chat summary. It lists the date range (Apr 23 → Jul 21, 2026 in the sample), the data sources (QuickBooks, PayPal), the expected, low and high net for the 30-, 60- and 90-day windows, the flagged risks and the confidence band. For a loan, the forecast should be checked with a bookkeeper first. The summary closes with this disclaimer: "It is not a substitute for accounting advice — verify with your bookkeeper before making financing decisions."